**Q: Where does Microsoft 365 fit in the Enterprise Search plugin's connectors, and what can replace it?**

Microsoft 365 is the included server for three of the connector categories in the Enterprise Search plugin from anthropics/knowledge-work-plugins. The alternatives named in the plugin's CONNECTORS.md differ by category:

- Email (`~~email`): Microsoft 365 is included, and no other options are listed.
- Cloud storage (`~~cloud storage`): Microsoft 365 is included, with Dropbox as another option.
- Office suite (`~~office suite`): Microsoft 365 is included, with Google Workspace as another option.

The `~~` names are placeholders for whichever tool is connected in a category. Although email has no named alternative, CONNECTORS.md also says that any MCP server in a given category works.